`send_message` is a small Python helper, written by the developer, that wraps a string in a `user.message` event and delivers it to a Claude Managed Agents (beta) session:

```python
def send_message(text: str) -> None:
    client.beta.sessions.events.send(
        session_id,
        events=[{"type": "user.message", "content": [{"type": "text", "text": text}]}],
    )
```

A client that uses async tools calls it twice. The first call makes the opening request, "Deploy main to staging." The second, made while the custom tool is running, says "While that runs, draft the release note."